The growth analyst at a mobile game studio spends her Mondays on measurement: which apps are being promoted on TikTok, which conversions are tracked, and how the ads performed. She wonders whether Claude has tools that touch those areas.

For apps, the TikTok for Business plugin in the Claude marketplace lists three tools: `app_info_get`, `app_list_get` and `app_optimization_event_get`. It also lists `pixel_list_get` and `custom_conversion_list_get`, whose names refer to pixels and custom conversions. For reporting, it lists `report_integrated_get`.

All six come from the TikTok for Business MCP Server, a bridge built on the Model Context Protocol (MCP) that, according to the listing, connects Claude directly to the TikTok Ads platform. Performance reporting is one of the four core advertising functions that the listing says the server exposes as tools, alongside campaign management, audience configuration and creative operations.